You notice an agent editing the wrong records and want its response to end now. In Claude Managed Agents (beta) on Claude Models on Google Cloud (Anthropic managed), withdrawing Google Cloud access would leave the session going, so start with the event that stops the model response immediately. Expect that an edit already in progress as a tool call can still complete, and that earlier edits remain in place, since the event undoes no past action. That event is `user.interrupt`, and it should be sent by itself as the first stop step.